To narrow the Transactions tab of the TRES Finance ledger by whether rows carry notes, or by what those notes say, a shared link needs a single query parameter. Passing `-1` returns rows without notes, passing `1` returns rows with them, and passing free text runs a search over note content. The show-all value, `0`, is simply omitted. The tres-ledger-link skill, which ships in the TRES Finance plugin for Claude Code and assembles these filtered URLs, names this parameter `commentContains`.

```
https://<org-subdomain>.tres.finance/ledger?commentContains=-1
```